**Auditing old services that call various Claude models. How do I tell which ones are still supported?**

*I inherited a dozen small apps, each pinned to whatever Claude model was current back then. I assumed I'd have to open every model's own page one by one.*

You can skip that. The Model deprecations page at https://platform.claude.com/docs/en/about-claude/model-deprecations lists lifecycle status and retirement commitments for every Claude model, so one visit covers your whole inventory. A retirement commitment tells you how long a model is promised to stay around. For Claude Opus 5 (`claude-opus-5`), as an example, the status is Active (legacy) and retirement comes no sooner than July 24, 2027. Check each of your other models against the same page.